**Finding out when a stored claude.ai sign-in ends in Claude Code**

Ten days before a stored claude.ai sign-in runs out, `claude -p` with text output starts printing a single warning line to stderr. That behavior came with Claude Code 2.1.318, which also made the end date itself visible in two places. JSON results from `claude -p` carry it as `credential_expires_at`, while `claude auth status` reports it under the name `loginExpiresAt`.